An operations director who is an Owner on her agency's Claude Team plan is drafting a rollout checklist. She wants account managers to hand Claude a whole campaign in one conversation and have the pieces run in parallel, and she wants no surprises on launch day.

The feature is the new version of Claude projects, in public beta on Team and Enterprise plans, and two prerequisites belong at the top of her list. Projects need Chat and Cowork unified, found in Organization settings > Capabilities, and they need Claude Code cloud sessions turned on.

On Team plans, Chat and Cowork unified turns on by default on December 1, 2026, unless an admin chose "Keep disabled." She should check whether anyone made that choice, then confirm both settings are on before turning on Project coordinator.